Priya builds internal tools for a mobile games studio, and her next ticket is to write code against AppTweak's API. She would rather not keep switching between her editor and a browser tab to read the reference and try calls by hand. She wants to look things up and test requests from the coding agent she already works in.

The plugin for this job is AppTweak API, which AppTweak makes and lists in the Claude marketplace. Its listing describes two things it lets a user do from their coding agent: explore the AppTweak API documentation, and execute API requests. Both match what Priya needs, since she can read how the API works and run requests against it in the same place. To get it, she opens the AppTweak API page in the Claude marketplace and uses the "Add to Claude" button.